**Q: I inherited our Claude Tag admin duties and have no idea who granted which GitHub repos where. Is there one screen that lays it out?**

Yes, the GitHub page. In **Organization settings > Claude Tag**, select the **Claude's connectors** tab under **Claude's access**, then select **GitHub**. The page shows how many GitHub accounts the Claude GitHub App is installed on.

Its **Access from** table lists both kinds of grant: each repository picked for a place (Slack, a workspace, or a channel) and each repository a bundle holds. Two columns explain each row:

- **Set by** reads **Here** for a repository picked for a place, or names the bundle that holds it.
- **Used at** names where each one applies.